"Turn off the kitchen lights" should always end in a device command, so a smart-home app built on Claude Fable 5 compels the model to pick one of its functions. Pointing the same requests at `claude-fable-5-2` produces a 400 `invalid_request_error`.

The cause is `tool_choice`, the Messages API setting that decides whether Claude may, must or must not call a tool. Claude Fable 5 accepts four types: `auto`, `none`, `any` and `tool`. Claude Fable 5.2 keeps `auto` and `none` and refuses the two forcing types, `{type: "any"}` and `{type: "tool", name: "..."}`. The token counting endpoint applies the same rule, so any pre-flight count that carries a forced choice fails too.

The developer switches command turns to `auto`. Turns that must stay free of tool calls can still send `tool_choice: {"type": "none"}`.